**Why one tool call is retried during MCP sampling with tools**

In MCP protocol version `2026-07-28`, a server that needs the client's language model partway through a request replies with an `InputRequiredResult`, and the model's output comes back on a retry. The example flow therefore repeats the original request once per round with a fresh id. After the opening call (id 1), the retry with id 2 delivers the model's `tool_use` blocks requesting tools, and the retry with id 3 delivers the final response. All three are `tools/call` requests from a client with `sampling.tools`. Sampling is deprecated in this version and SHOULD NOT be adopted by new implementations.